A marketing team lead spends her day in group chat, where small tasks pile up in conversations. She would like a way for anyone on the team to pass a job to an AI right where the discussion is happening.

Claude Tag is built for that. It lets teams hand work to @Claude in any channel, and Slack was its launch partner, according to Anthropic's Salesforce case study, originally published Oct 26 2026. The handoff is addressed to @Claude and takes place in the channel.

The case study names two other connections between Claude and Slack, which she should not mix up with this one. Slackbot is the AI assistant built into Slack, powered by Claude. The Slack MCP in Claude Enterprise lets employees pull Slack context into Claude and act on it directly. Claude Tag is the one for handing over work in a channel.